**My MCP client won't connect to my Python server and I can't tell which side is broken. Where do I start?**

Take the client out of the picture first. A Model Context Protocol (MCP) client like the TypeScript one in the "Build an MCP client" tutorial launches the server from a command you supply, so run that command on its own and check that the server starts. If relative paths aren't working, switch to absolute paths.

When the Python server is a `uv` project, start it with `uv --directory <folder> run <file>` so that it runs with its own dependencies. Passed to the TypeScript client, that looks like this:

```bash
node build/index.js uv --directory /path/to/server run server.py
```